**Approving every pending tool call in a session**

To say yes to all waiting tool calls in Claude Managed Agents (beta), first check two conditions: the session must define no custom tools, and its sandbox must not be self-hosted. If both hold, Python code can watch the event stream for idle events, stop when the turn ends, and otherwise approve each blocked call. The idle event is `session.status_idle`, the blocked state is `requires_action`, and each approval is a `user.tool_confirmation`.

```python
with client.beta.sessions.events.stream(session.id) as stream:
    for event in stream:
        if event.type != "session.status_idle" or not event.stop_reason:
            continue
        if event.stop_reason.type == "end_turn":
            break
        if event.stop_reason.type == "requires_action":
            for event_id in event.stop_reason.event_ids:
                client.beta.sessions.events.send(
                    session.id,
                    events=[{"type": "user.tool_confirmation", "tool_use_id": event_id, "result": "allow"}],
                )
```